**Q: How is the check step in /math-proof:siege invoked, and what if it prints ERROR?**

The math-proof plugin's `/math-proof:siege` skill runs this command, where SCRIPT stands for the `ledger.py` bookkeeping script and DIR for the run directory:

```
SCRIPT check DIR {r} {CAP} {MIN_ROUNDS} {attempt}
```

The four numbers are the round, its query cap, the MIN_ROUNDS setting and the plan attempt. The script numbers the round's ledger lines, appends them to `DIR/ledger.md`, and prints exactly one verdict line beginning WAVE, CONCLUDE, RETRY or TAIL. A line beginning `ERROR:` means the command was malformed: DIR must come first, as an absolute path, followed by the four numbers. The command is corrected and rerun, and that rerun does not count as a plan attempt.